**Q: Two basic things I need from Claude's computer toolset: entering text, and finding out where the mouse pointer is. Which actions do those?**

Text entry is the `type` action. In the Claude Messages API, its input type is `ComputerTypeInput`, and it types the string in its `text` field on the keyboard:

```json
{ "text": "Quarterly report" }
```

Locating the pointer is the job of `cursor_position`, whose input type is `ComputerCursorPositionInput`. It gets the current (x, y) pixel coordinate of the cursor.

The two calls appear as `ComputerTypeToolUseBlock` (with `name: "type"`) and `ComputerCursorPositionToolUseBlock` (with `name: "cursor_position"`), and both carry `toolset_name: "computer"`.